**With workload authorization grants in Claude Managed Agents, where does the access token come from if I never supply one?**

Anthropic obtains it for you. In this beta feature of the Claude API (available by request), your part is a one-time setup: add a `wag` credential to a vault and register your organization's issuer URL with the MCP server's authorization server.

After that, Anthropic gets an access token whenever an agent needs one:

1. A session calls the MCP server, and Anthropic signs a grant. The grant is a short-lived JSON Web Token (JWT) identifying both the agent and your organization.
2. Anthropic sends the grant to the MCP server's authorization server, which returns an access token.
3. Anthropic calls the MCP server using that access token.

The grant is what gets exchanged, and the resulting access token is what the MCP server receives.